Runner 212's finish time is sitting in a variable, fetched from a marathon's timing system because an agent writing race recaps asked for it. The developer now has to package it so that the agent gets it back.

With Anthropic's Managed Agents, the output of a custom tool (a tool that the developer's client runs) travels in a `user.custom_tool_result` event with three fields. `type` is `"user.custom_tool_result"`. `custom_tool_use_id` is the ID of the `agent.custom_tool_use` event that requested the call, such as `"sevt_abc123"`. `content` is a list of blocks, so the sentence goes inside a text block. In the Python SDK's `client.beta` namespace:

```python
client.beta.sessions.events.send(
    session_id=session.id,
    events=[
        {
            "type": "user.custom_tool_result",
            "custom_tool_use_id": "sevt_abc123",
            "content": [{"type": "text", "text": "Bib 212 finished in 3:14:08."}],
        }
    ],
)
```

Inside a streaming loop, `event.id` takes the place of the literal ID.